**When inactive VS Code sessions are archived automatically**

Inactive sessions in Claude Code for VS Code can be archived automatically, and version 2.1.277 (September 18, 2026) began telling users about it through a one-time notice. The release also supplied a way to reverse archiving for the whole Archived sessions group, through an action on that group labeled "Unarchive all".